**Body parameters of Upload File in the Claude API**

`POST /v1/files`, the Claude API's beta Upload File method, reads two parameters from its form-data body. The first, `file`, is the file to upload, in binary format. The second, `expires_in_seconds`, is an optional number that gives the time from upload until the file expires. A request can send `file` alone, as this curl form argument does:

```bash
-F 'file=@/path/to/file'
```